**Handing the thinking migration to Claude**

Converting many Claude API calls from `budget_tokens` (extended thinking) to adaptive thinking doesn't have to be done entirely by hand. For a look at what would break, with the code left alone, send:

```text
/claude-api check what moving off extended thinking changes in this project, as https://platform.claude.com/docs/en/build-with-claude/extended-thinking/migration describes. Don't edit code.
```

To have the existing project migrated, send:

```text
/claude-api migrate from extended thinking to adaptive thinking in this project, as https://platform.claude.com/docs/en/build-with-claude/extended-thinking/migration describes
```

Both tasks run through the `/claude-api` command, and both name the migration page's address.